`helm upgrade cma kubernetes/chart` deploys the sandbox chart during a Kubernetes database restore of self-hosted Claude Managed Agents, and deploying it restarts the dispatcher. Bring back any workers you stopped first, then run it from the top directory of the old release's archive:

```bash
helm upgrade cma kubernetes/chart --namespace cma -f cma-values.yaml --wait
```

Repeat it for every environment, each time substituting that environment's Helm release name, namespace and sandbox values file. Sessions created since the backup permanently lose their `/workspace` files when the sandboxes start, idle cleanup off or not.